**Q: Porting a service from the first-party Claude API to Claude Models on Google Cloud (Anthropic managed). How much should I expect to lose?**

Not much. On this Anthropic-operated platform, feature availability follows the first-party Claude API, apart from a short list of exceptions. Audit your code for these:

- Fast mode depends on the model; Claude Opus 5 doesn't have it here.
- MCP tunnels aren't supported.
- Computer use works, but some models reject the `computer_20251124` tool version.
- Self-hosted sandboxes (beta) need a worker you write yourself.
- User profiles have no listed delete and fail on older SDK clients.

Per-message `effort`, server-side `fallbacks`, fine-grained tool streaming, `inference_geo` and OpenTelemetry API spans also have platform-specific notes. Managed Agents webhooks and thinking block-binding controls are unconfirmed, so test them first.